The review-issue command of the anthropics/claude-cookbooks repository, stored at `.claude/commands/review-issue.md`, organizes Claude's handling of a GitHub issue into eight numbered steps:

1. Gather issue context
2. Classify the issue
3. Check for related context
4. Draft a response
5. Suggest labels
6. Present the review
7. Get user approval
8. Take action (if approved)

The final step is conditional, since it depends on the approval collected in step 7.